An agent can run without user, project or local settings files, although it will still receive inputs such as managed policy, which load regardless of the sources chosen. In the Claude Agent SDK, skipping all three sources at once takes an empty list on the options object:

```typescript
const options = {
  settingSources: [],
};
```

That field is named `settingSources` in TypeScript, and Python developers pass `[]` to `setting_sources`.